A birdwatching app collects sighting tables from public nature reserve pages, and its developer wants Claude to run code inside the page to gather the rows. The same browser profile happens to be signed in to the company's email.

In the Claude API browser use tool, the member for this is `javascript_exec`, which is off by default. Enable it like so:

```json
{"type": "browser_toolset_20260801", "configs": {"javascript_exec": {"enabled": true}}}
```

Do this only if the application's executor implements the member and the task needs it. The signed-in profile rules the current setup out: `javascript_exec` runs with the page's full privileges, so it belongs only in sessions that hold no credentials. The developer should move this job to a credential-free session first. Browser use runs on Claude Opus 4.8 and later, Sonnet 5 and later, Haiku 5.5, and Fable and Mythos models, not in Managed Agents.